**The icd10-cm-skill: coding an encounter for a claim**

The icd10-cm-skill belongs to Anthropic's Claude for Healthcare plugin and lives in the GitHub repository anthropics/healthcare at `plugins/healthcare/skills/icd10-cm/SKILL.md`. Its job is to read a clinical note and extract the billable ICD-10-CM diagnosis codes, building the claim as a professional coder would. The skill's description says to use it when a user says "code this encounter", "assign ICD-10 codes", "what diagnosis codes apply" or "code this chart", or whenever clinical documentation has to become claim-ready diagnosis codes.

The skill divides the work into two distinct steps. The first settles which conditions belong on the claim. The second finds the exact code for each one. Errors arise in both, the skill notes: coders miss claims by listing the wrong conditions, and also by coding the right condition at the wrong specificity.

For the first step, the governing idea is that a claim reflects the encounter rather than the patient's chart. Citing the ICD-10-CM Official Guidelines for outpatient coding, the skill sets this order:

1. The reason for the visit, which is the first-listed diagnosis.
2. Conditions evaluated, managed or treated at this visit. A medication refill counts as management, and so does a note of "stable, continue current plan".
3. Chronic comorbidities, but only those that were addressed or that changed medical decision-making at this visit.

Applied properly, this produces a short list. According to the skill, a correctly coded outpatient encounter usually carries 1 to 4 codes. A longer draft signals that the problem list is being coded instead of the encounter, and the remedy is to cut whatever was not actually evaluated, managed or treated at that visit.